**Briefing for attorneys: the brief a non-lawyer may bring from `worker-classification`**

Attorneys who support HR teams may be handed a brief produced by the `worker-classification` skill, part of the employment-legal plugin in Anthropic's claude-for-legal repository. The skill evaluates a proposed engagement as employee, independent contractor (IC), agency temp or vendor. When a non-lawyer user says the classification call has not been reviewed with an attorney, the skill has Claude give that user a brief with seven items:

1. The arrangement as described: work, control, economics and structure.
2. The jurisdiction and which tests were applied.
3. Test-by-test results with cites and currency.
4. The gap analysis, marked 🔴 for significant risks, 🟡 for weaker points and ✅ for clean factors, with the weak prongs called out.
5. Open questions and what is unresolved.
6. What could go wrong.
7. What to ask the attorney.

Item six names the misclassification theory on which this arrangement most likely fails, and it adds any prior-audit or settlement overlay if one exists.

Item seven shapes the conversation the user is likely to start. Expect three questions: is IC viable here, would restructuring through an agency or vendor remove the risk, and what contract terms are needed to support the classification.

The cites and currency in item three reflect a rule of the skill. It does not state the law for any jurisdiction on its own, and it requires every test, factor and carve-out to come from verified current research.